Aaliyah, a support engineer, copies tickets by hand from her team's issue tracker into Claude. She'd like the background workers fixing those bugs to read the tracker themselves. The tracker has an MCP (Model Context Protocol) server, and her repository lists it in `.mcp.json`.

For a Claude Code project, in public beta on Pro, Max, Ultra, Team, and Enterprise plans, the route is a connector on her claude.ai account. Cloud threads, the project's worker sessions in the cloud, don't load a repository's `.mcp.json` servers. They start with the claude.ai connectors that their cloud environment's network access allows.

Before creating the project, Aaliyah opens claude.ai/customize/connectors and checks that the MCP server shows as connected. A connector that the environment's network access doesn't allow isn't among those a thread starts with.